Compactions in Claude Managed Agents sessions came under API tracing on December 16, 2026. The same change relocated some data: a compaction's model and token usage moved onto the spans for that compaction's model requests. Any query that reads the model or the token usage from the compaction span, `anthropic.compaction`, needs to be updated to read them from the model request spans.